**If MCP drops initialization, how does the server know anything about my client?**

Each request tells it. SEP-2575 ("Make MCP Stateless", created 2025-06-18, Final status) refactors the Model Context Protocol to be stateless-first. It removes the initialization handshake and "unbundles" the handshake's functions into discrete, stateless components, so clients and servers can exchange information without a mandatory cycle that creates state.

Under this design, metadata that used to be negotiated once during the handshake must be included with every request. The protocol version, for instance, goes in the request's `_meta` field, and on HTTP it also goes in the `MCP-Protocol-Version` header. A request is then self-contained and can be processed independently. Since the SEP records the design as accepted, confirm present-day requirements in the current MCP specification.